**Q: With fine-grained tool streaming on, the Claude API still validates the tool JSON before forwarding it to me, doesn't it?**

It doesn't, and that is the defining trait of the feature. Fine-grained tool streaming is a form of message streaming in the Messages API. It sends a tool's input to your client as Claude writes it, without the server first buffering the JSON or checking it.

One exception concerns strict tools, meaning tools under strict tool use, where Claude's inputs follow the tool's JSON Schema. On models later than Claude 5.5, a strict tool's input can arrive in larger parts or all at once. A client that shows tool arguments as they appear should be ready for both delivery patterns on those models.